**Smart reports for cost and budget conversations**

Smart reports on Claude Enterprise plans attach cost to work: they show which kinds of work a team does with Claude and what each kind costs, at list price. They also supply evidence for renewals. An admin can enter a budget conversation with a per-team view of adoption, cost, and output in place of a blended usage number. The reports aren't designed for evaluating individual performance or making employment decisions and should not be used that way.